**Geometry paths C2 and B in rfq-to-quote**

`C2` and `B` are two of the geometry paths in the design step of Claude for Manufacturing's rfq-to-quote skill. Path `C2` applies when the line has a drawing. It is the normal case, and the model is built from the drawing in a new document. Path `B` applies to a drawing plus a different prior part's model: that model is opened, the drawing's changes are applied, and the result is saved as a new document. The prior model is never overwritten. `B` falls back to `C2` when the prior model is unavailable or the changes are not its parameters.